**`_browser_state` turns any exception into `ToolsetUsageError`**

`_browser_state` (TypeScript: `browserState`) is the driver method that reports tabs and changes to the browser toolset, a beta part of Anthropic's Python and TypeScript SDKs. It is an exception to the usual error rule. Elsewhere, a `ToolError` becomes an error result for Claude and the run carries on. When this method raises anything at all, `ToolError` included, the SDK raises `ToolsetUsageError` in response. Claude reads nothing, and the run stops.